**Two jobs share one IAM role. Can a Claude federation rule tell them apart?**

*Our nightly summarizer and our tagging job run under the same role, so their ARNs are identical. Am I stuck?*

Not necessarily. A token from AWS STS `GetWebIdentityToken` carries more than the role ARN in `sub`. It also has a claim named `https://sts.amazonaws.com/`, which holds `aws_account`, `org_id`, `principal_id`, and any `request_tags` the caller passed. When role ARN and audience are too coarse, a Workload Identity Federation rule for the Claude API can match on those values through a `condition` written in Common Expression Language (CEL). For your case, each job could pass different request tags. Tags appear in the claim only if the caller passed them.